**Managed Agents on Google Cloud: availability and lifecycle**

Claude Models on Google Cloud (Anthropic managed), the Anthropic-operated Claude API reached through a Google Cloud project, supports Managed Agents. Developers use it through the platform's beta SDK clients, such as `AnthropicGoogleCloud` in Python and TypeScript or `googlecloud.NewClient` in Go. Two gaps affect design. MCP tunnels are not available, and self-hosted workers are the developer's own code, because neither the pre-built workers nor the environment-key procedure applies on this platform.

The lifecycle follows from when authorization happens. Consider two kinds of resource: a session, which runs agent work, and a deployment, which has scheduled runs. For both, access is evaluated once, at creation. An IAM change made afterward does not reach work already set in motion. A session continues after its creator's access is revoked, and a deployment keeps to its schedule because individual runs do not trigger a new check of that access.

Stopping is therefore an explicit operation on the resource:

| Resource | How to stop it | Condition |
|---|---|---|
| Running session | Send a `user.interrupt` event | The event is sent by itself |
| Interrupted session | Archive or delete it | Once its status is `idle` |
| Deployment | Pause or archive it | Revoking the creator's access is no substitute |

For a session the order matters: the interrupt comes first, `idle` follows, and archiving or deletion comes last. An automated shutdown script should wait for `idle` between the first and last steps, and should handle deployments separately.